Creating a new table, adding a text box, inserting an image and building most shapes on a slide are all tasks that the Pitch Agent's pitch-deck skill assigns to a library. For tables, the reason given is that the library takes care of cell structure and relationships automatically. The same holds for any other operation that the library's API covers. That library is python-pptx, and the guidance appears in the PowerPoint XML Reference in anthropics/financial-services.